# Questions advisors ask about the Claude for Financial Advisors disclosure

These answers report what Anthropic's disclosure says about Claude for Financial Advisors, its plugin of workflows for financial advisors.

**Will the plugin tell me what a client should buy?**
No. It supports professional workflows, but investment advice, personalized recommendations, suitability determinations, portfolio allocations, target prices and rankings are outside what it provides. The same holds for recommendations about any security, investment, financial product, transaction, counterparty or strategy.

**Does Anthropic watch my clients' accounts or place trades?**
The disclosure says it does neither. Anthropic does not monitor accounts, portfolios, holdings, customers or market activity, and it does not facilitate or execute transactions. It exercises no discretion or authority over any account or transaction, makes no investment decisions, does not act on behalf of clients or users, and offers no ongoing portfolio management or advisory services.

**Does Anthropic weigh a client's personal situation?**
According to the disclosure, Anthropic does not consider any person's financial circumstances, investment objectives, risk tolerance, tax status or other personal characteristics when generating outputs.

**May I send an output straight to a client?**
Outputs are not intended for direct distribution to clients, investors or the public without any review and approval required by your firm. Where content came from a third-party provider, that provider's terms and restrictions still apply.

**Who answers for what I do with an output?**
The user does. Sole responsibility for investment decisions, client communications, supervisory review, recordkeeping and compliance with applicable laws, regulations and firm policies stays with users. Anthropic does not monitor, supervise or assess the suitability, legality, appropriateness or compliance of actions taken based on outputs.